All of the successful breaks were in low-severity scenarios, Anthropic said after checking them manually, adding that mitigation work was under way. With content-scanning probes and the action-checking safety classifier both running, the attack success rate was 0.3% for Claude Fable 5 and zero for Claude Mythos 5, Claude Opus 5 and Claude Sonnet 5. Anthropic published these numbers on August 26, 2026, from the Claude in Chrome prompt injection evaluation that uses attacks sourced by professional red-teamers.